Three attempts in, the installer on a film festival's VM still declines to hand out a new secret. The developer, whose screening-schedule MCP server is reached by Claude through this machine, has been repeating the same command with nothing in the configuration changed.

The refusal is intended behavior for MCP tunnels on Claude Platform (research preview). In a Docker Compose deployment with programmatic access, the `setup` service carries a `--token-version` argument, and the setup binary will not rotate the tunnel token while that value is unchanged. Raising the integer is what requests a rotation.

In `docker-compose.yaml`, the developer increments it, for example from `--token-version=1` to `--token-version=2`. After exporting the Workload Identity Federation identifiers and a freshly minted OIDC JWT, running `docker compose run --rm setup` from `mcp-tunnel/` performs the rotation.